Tomás plans to install Claude on his team's Ubuntu machines first and send out settings later. He has also exported a settings file from the app and intends to add a few lines in a text editor so that the app stops trying to reach Anthropic's servers from the isolated network.

Both steps need changing. With the offline Linux package of Claude Desktop on third-party (3P), the configuration should be delivered to the devices before the package is installed. To stop the app from contacting Anthropic, that configuration also needs the keys that turn off connections to Anthropic.

Because Tomás uses the in-app configuration window, he should change those settings in the window and only then export the file. The app can ignore the settings in an exported file that someone has edited, so his hand-added lines might have no effect.